**Q: Am I right that `incident-investigate` isn't limited to incident channels? I'd like to use it on alerts in our team's regular oncall channel.**

You are right. The `incident-investigate` skill of the claude-tag-oncall plugin runs mainly in incident channels, the short-lived channels opened per incident, but it also works in a team's standing monitoring channel. There it works in the thread of whatever raised the issue. It applies when an alert lands, whether a bot posted it or a person typed it, and also when someone asks there. In either place the job is the same: triage and investigate, report findings that a human can check, and fix the problem where possible.